# Worked example: deploying the docket watcher as a Claude Managed Agent

Suppose a team wants to run the docket watcher from Claude for Legal (GitHub repository anthropics/claude-for-legal) headlessly, behind its own orchestrator. The docket watcher is one of five scheduled agents with a Claude Managed Agents template; the others are the regulatory feed monitor, renewal watcher, diligence grid and launch radar.

**The template.** The directory `managed-agent-cookbooks/docket-watcher/` follows the cookbook pattern of an `agent.yaml`, depth-1 subagents and steering examples. It references the same system prompt and skills as its plugin counterpart.

**The command.** The team exports an API key and passes the agent's slug to the deploy script:

```bash
export ANTHROPIC_API_KEY=sk-ant-...
scripts/deploy-managed-agent.sh docket-watcher
```

**What the script does.** `scripts/deploy-managed-agent.sh` carries out four jobs:

1. It resolves file references.
2. It uploads skills.
3. It creates the leaf-worker subagents.
4. It POSTs the orchestrator to `/v1/agents`.

**Adding the other agents.** Only the slug changes:

```bash
scripts/deploy-managed-agent.sh reg-monitor
scripts/deploy-managed-agent.sh renewal-watcher
scripts/deploy-managed-agent.sh diligence-grid
scripts/deploy-managed-agent.sh launch-radar
```

**Passing work between agents.** With several agents deployed, the team can study `scripts/orchestrate.py`. That file is a reference event loop which routes `handoff_request` events from one agent to another through the team's own orchestration layer.

**A limit to plan around.** Subagent delegation, named `callable_agents`, is marked in the README as a Research Preview capability, and it supports a single delegation level. The per-agent READMEs give the security tier and handoff guidance for each agent.